**Where would an admin's edit to our retention policy appear in the Compliance API Activity Feed, and does the feed catch every settings change?**

Look for a `claude_organization_settings_updated` activity; the retention edit is recorded there as a `data_retention_periods` update. Activities of this kind record a change that someone saves to a setting.

The feed does not catch everything that can affect a setting. When Anthropic changes a setting's default, no activity is recorded at all. A history of saved edits therefore can't be trusted to tell you what applies today. To read a setting's current value, call the Get effective organization settings endpoint.